Of the forty game studios that license a Claude-based dialogue tool for non-player characters, most never ask where safety data is kept. One publisher does: it wants that data in its own cloud account. A second studio has a different demand, which is the ability to cut off its encryption key on its own decision.

Those two requests match the two cases in which a vendor using Enterprise Frontier Safeguards (EFS) on Claude Platform should use a customer's own bucket and key: the customer needs to keep safety data in their cloud account, or the customer needs to be able to revoke their key. The publisher holds a bucket in Amazon S3 or Google Cloud Storage, with a key being optional. The second studio holds its own key, since whoever holds the key can revoke it for the traffic that uses it.